Choose the Compliance API when a Claude Enterprise organization needs to audit or export what occurred. It retrieves chats, files, and session transcripts, along with activity, projects, and users, in response to calls that you make to Anthropic's API. Its companion feature, Inference hooks, has a different purpose: stopping a governed request before it reaches the model.